Perfect scores come easily when nothing gets checked. On models with preserved thinking, such as Claude Fable 5.2 and Claude Mythos 5.1, the Claude API verifies only the thinking blocks that a request sends back. A replay whose conversations rarely or never return such blocks can report no breaks however the application edits its history. Trust a clean run only when thinking was replayed on most turns. Under any other condition, treat the measurement as broken and replace the captured conversations that fed it, known as the test slice.